Whenever Priyanka's team adds a genre to its script generator, someone edits the one giant Claude prompt and everyone has to recheck the older genres. Her manager also asks why every request runs every processing step, including steps that have nothing to do with the topic.

Restructuring the app as a routing workflow answers both concerns. The pattern categorizes each input and forwards it to exactly one specialized pipeline with its own workflow, prompts or tools. The design is scalable: new categories are easy to add without affecting existing ones. If the team has Educational and Comedy pipelines and now wants Storytelling, it adds that category with its own prompt and leaves the other two as they are. The design is also cost-efficient, since only the processing that is actually needed gets run. A comedy topic triggers the Comedy pipeline and none of the others.